About 30% lower cost per domain found was the result for Claude Opus when it was compared with Claude Sonnet on one shared stream of alerts. Opus was about twice as expensive per run, but it discovered about three times as many distinct domains. These figures come from a deep-pivoting test, in which an investigation follows details unique to an attacker to uncover related sites. The social engineering defense company Doppel ran the test between October 5 and 14, 2026, and reported the numbers.